**`User-Agent` header for fetching Wikipedia pages to summarize with Claude**

The `User-Agent` header identifies the client that makes an HTTP request. Wikimedia asks clients to send an identifying one and refuses the default python-requests value with a 403 status. For that reason, the Claude Cookbook recipe "Summarizing web page content with Claude Haiku" sets its own value when its Python code downloads a Wikipedia article with the `requests` library:

```python
url = "https://en.wikipedia.org/wiki/96th_Academy_Awards"
headers = {
    "User-Agent": "claude-cookbook-example/1.0 (https://github.com/anthropics/claude-cookbooks)"
}
response = requests.get(url, headers=headers, timeout=30)
```

The header belongs to the page download, which happens before the content is sent to the Claude API.